**I pushed `relaunchEnforcementHours` through our MDM to machines on Claude Desktop v1.40609.0 and got a warning instead of an effect. Did I type it wrong?**

The delivery channel was the problem. In v1.40609.0 (2026-08-27) this integer was read only from served configuration, meaning a bootstrap URL, at `bootstrap.relaunchEnforcementHours`. A value in device management or in a local configuration file was ignored with a warning.

Claude Desktop v1.46388.1 (2026-09-04) changed that. It allowed the key from device management as well as served configuration, and it moved the nested path to `lifecycle.relaunchEnforcementHours`. The move was breaking: v1.46388.1 stopped reading the old path, and earlier releases do not read the new one. The flat MDM key name `relaunchEnforcementHours` stayed the same.